Unit conversions are the stubborn spot in a Claude-powered brewing calculator. Round seven added a conversion table to the prompt, round eight added worked examples, round nine added a reminder, and the eval cases for that feature have not budged. A fourth block of text is already drafted.

In eval hill-climbing (changing a Claude app and re-running a fixed eval until the score stops moving), three rounds without movement on a feature signal a wall. Adding more content at that point is grinding. One question has to be settled first: where does the failure come from?

- The grader, which may be marking acceptable answers as wrong.
- The harness that runs the eval.
- A structural limit, rather than missing content.

The developer sets the draft aside and works out which of these explains the failing conversion cases before writing anything further for that feature.